`anthropic.AnthropicBetaAdvisorTool2026_03_01` is the Go SDK constant that enables the beta advisor tool on the Claude API. It goes in the `Betas` field of `anthropic.BetaMessageNewParams`, sent through `client.Beta.Messages.New`. The advisor tool is server-side and adds an advisor model beside the top-level executor model.

```go
response, err := client.Beta.Messages.New(ctx, anthropic.BetaMessageNewParams{
    Model:     "claude-sonnet-5-6", // executor
    MaxTokens: 4096,
    Tools: []anthropic.BetaToolUnionParam{
        {OfAdvisorTool20260301: &anthropic.BetaAdvisorTool20260301Param{
            Model: "claude-opus-5-6", // advisor
        }},
    },
    Messages: []anthropic.BetaMessageParam{ /* ... */ },
    Betas:    []anthropic.AnthropicBeta{anthropic.AnthropicBetaAdvisorTool2026_03_01},
})
```